The `messages` array (`Messages` in the C# and Go SDKs) has two rules when a Messages API request goes to Claude Sonnet 5.6. First, the array must not end with a prefilled assistant turn. Second, when the request sends thinking blocks back to the model, everything before those blocks must stay unchanged. Thinking blocks are response content blocks of type `thinking`. A request to `claude-sonnet-5-6` that breaks either rule can return a 400 error.